**A password spotted in a pull request**

A reviewer at a bike-sharing company opens a change to `values.yaml` for the Claude Enterprise MCP tunnel's Helm chart. The office forward proxy demands a login, and the author has written a service account's name and password into the proxy address.

The reviewer rejects the change. On Helm, credentials stay out of the `HTTPS_PROXY` address, because the pod spec and the Helm history both store that address. When a forward proxy requires credentials, the preferred fix is a rule on the proxy that lets the tunnel stack through without them. The author asks the network team for that rule and gives the setup component and the tunnel client a plain address:

```yaml
setup:
  extraEnv:
    - {name: HTTPS_PROXY, value: "http://proxy.example.corp:3128"}
tunnel:
  client:
    extraEnv:
      - {name: HTTPS_PROXY, value: "http://proxy.example.corp:3128"}
```